The Binder Gauntlet guide (anthropics/life-sciences) describes the handover of designed miniproteins to the bench. The team that runs expression and binding assays should receive the surviving panel, the report, the validation dossier, the models and the controls. For each lead, the dossier names a binding-dead mutant, which is included as the assay's specificity control. The target's natural partner serves as a positive control. In the guide's words, "A yes or no binding readout is the first result that means anything."